# Request settings by starting model: a grid for Claude Opus 5.6

Find the column for the model that your Messages API code calls now. Each "Yes" is a step toward Claude Opus 5.6 if you use that feature.

| Step | Opus 5 | Opus 4.8, Opus 4.7, Sonnet 5 | Opus 4.6 | Sonnet 5.5 |
|---|---|---|---|---|
| Thinking type to remove | `disabled` | `disabled` | `disabled` | `between_tools` |
| Replace thinking budgets with an effort level | No | No | Yes | No |
| Remove sampling parameters | No | No | Yes | No |
| Set effort explicitly | Yes | Yes | Yes | Yes |
| Change forced tool use to `auto` | Yes | Yes | Yes | No |
| Check fast mode requests | Yes | No | Yes | No |
| Limit each batch request to 128,000 output tokens | Yes | Yes | Yes | Yes |

**Computer use.** From Claude Opus 5, 4.8, 4.7, 4.6, or Claude Sonnet 5, move to the toolset and update your agent loop. From Claude Sonnet 5.5, replace the `computer_20251124` tool with the toolset on Amazon Bedrock.

**Advisors and fallbacks.** Code from Claude Opus 4.8, 4.7, 4.6, or Claude Sonnet 5 that uses the advisor tool needs a supported advisor and should expect encrypted advice. A fallback is a model that retries a refused request. Code from Claude Sonnet 5.5 or Claude Sonnet 5.6 replaces any Sonnet model named as an advisor or a fallback.

**Schemas.** Every column shares two steps with Claude Opus 5.5, 4.5, and 4.1. Strip nonstandard keywords, `nullable` for example, from output schemas and strict tools. If you use structured outputs or strict tools, handle output that fails your schema.

The grid leaves out platform, conversation history, and MCP steps.